Kenji wrote a minimal storage adapter for his marketing team's agent, with only a write method and a read method. Now his dashboard can open a helper agent's messages, but it can't list which helpers ran in a session.

The gap is an optional method. A Claude Agent SDK `SessionStore`, which mirrors transcripts to an external backend, requires just `append` and `load`. In TypeScript, `listSubagents({ sessionStore })` requires the adapter to also implement `listSubkeys`. By contrast, `getSubagentMessages({ sessionStore })` uses `listSubkeys` when it is available and falls back to the direct subpath when it is undefined, which is why reading worked.

Kenji adds a method with this signature to his adapter:

```typescript
listSubkeys?(key: {
  projectKey: string;
  sessionId: string;
}): Promise<string[]>;
```

Subagent transcripts are mirrored under `subpath: "subagents/agent-<id>"`.